**Can Claude API compaction fire every 20,000 tokens, or after a set number of messages?**

*My chats are small and I'd like frequent summaries. I assumed the trigger could be any size, or could count turns.*

Neither option is supported. In threshold compaction, the Messages API beta (header `compact-2026-01-12`) that automatically summarizes older context, the `trigger` parameter of the `compact_20260112` edit decides when summarizing begins. The only supported trigger type is `input_tokens`, so a message count can't serve as the trigger. The `value` must be at least 50,000 tokens, which rules out 20,000.

If you omit `trigger`, the default applies:

```json
{"type": "input_tokens", "value": 150000}
```

For the earliest compaction the parameter allows, keep the type as `input_tokens` and set `value` to 50000.